**Our Claude agent config mentions `skill_abc123`. Do I have to list every skill and filter on my side just to look that one up?**

No, the Claude Platform Skills API fetches a single skill directly. The Get Skill operation is `GET /v1/skills/{id}`, with the skill's ID placed in the path:

```
GET /v1/skills/skill_abc123
```

Listing with `GET /v1/skills` is the separate operation for browsing skills. Note that Get Skill addresses the skill as a whole. One particular version of it has a longer path, `GET /v1/skills/{id}/versions/{version}`.